**Sketching the pipeline for an aquarium shop**

On a whiteboard, a developer draws boxes labeled "customer question," "care sheets" and "Claude," then hesitates over the arrows. The shop wants fish-keeping answers based on its own care sheets.

The pattern being drawn is retrieval augmented generation (RAG), and it runs at the time a query is sent, in this order:

1. Relevant information is retrieved from the knowledge base, using the input prompt as the basis.
2. That information goes into the context window, the text the model can reference while generating, together with the original query.
3. The model uses the retrieved material to guide its output.

Step one need not be performed by the model, so the shop's own application can search the care sheets. The model can also do the retrieving, if it is set up with tool use and a retrieval function.